`DELETE /api/v1/monitor/{id}` deletes a Datadog monitor. The endpoint reference of the datadog-api skill in Anthropic's claude-tag-plugins repository attaches a precaution to it: if the monitor might be referenced by SLOs or by composite monitors, check the `can_delete` endpoint first. It takes comma-separated IDs in `monitor_ids`:

```
/api/v1/monitor/can_delete?monitor_ids=1,2
```